A finance analyst at a state health department is drawing a chart of where the money for Claude for government comes from. He has sketched a separate pot of funds for each organization and left a blank for who refills it.

The chart needs a billing account instead. In Claude for government, a billing account is the funding pool that pays for one or more organizations in a tenant, so a single account can sit behind several organizations. When people on an organization's self-managed seat tiers use Claude, that usage draws directly from the account's balance. Anthropic adds credit to the account, and the tenant administrators arrange that funding with Anthropic. His corrected chart runs from Anthropic to the billing account, and from the account to each organization it funds.